**I'm building little status labels for a Claude for Manufacturing report and the blue accent would look nice on them. Allowed?**

It isn't. The plugin's artifact style guide restricts the status pill, a small rectangular stamp with uppercase letter-spaced text, to semantic colors only, never the accent. Each of its three classes uses the soft token as background and the strong token for text:

```css
.status {
  display: inline-block;
  padding: 0.15rem 0.55rem;
  border-radius: 2px;
  font: 600 var(--text-xs) var(--font-body);
  text-transform: uppercase;
  letter-spacing: 0.04em;
}
.status--good { background: var(--good-soft); color: var(--good); }
.status--warn { background: var(--warn-soft); color: var(--warn); }
.status--critical { background: var(--critical-soft); color: var(--critical); }
```

So the radius is 2px, the weight is 600 at `--text-xs`, and the spacing is 0.04em. The guide's sample labels are Matched, Review and Blocking.